**`httpx2.ConnectError` and `httpx2.ConnectTimeout` during a token refresh**

`httpx2.ConnectError` and `httpx2.ConnectTimeout` on the first refresh request tell Anthropic's Python sample for Claude Platform Linked billing (Claude Platform OAuth beta) that the customer's refresh token never left the process. The sample had already saved a hold, a stored flag that blocks resending. It now saves the original record, `tokens`, to take the hold off, and re-raises. Every other `httpx2.TransportError` counts as a lost refresh, one that might have taken effect at `auth.claude.com`. In the code, `save_tokens` writes to the secret store and `is_lost` classifies `5xx` responses.

```python
try:
    response = httpx2.post(TOKEN_URL, json=request, timeout=REQUEST_TIMEOUT)
    lost = is_lost(response)
except (httpx2.ConnectError, httpx2.ConnectTimeout):
    save_tokens(connection_id, tokens)  # take the hold off
    raise
except httpx2.TransportError:
    lost = True
```